**New to this. Beyond making and editing tasks, can Claude leave a comment, add a file or put a tag on something in ClickUp?**

All three are covered by the ClickUp connector for Claude. Comments get two tools: `clickup_get_task_comments` retrieves the comments on a task, and `clickup_create_task_comment` adds one. Attaching a file to a task is the job of `clickup_attach_task_file`. For tagging, the connector has `clickup_add_tag_to_task`. These four tools all operate on ClickUp tasks, and they are part of the set of 24 tools named in ClickUp's listing in the Claude marketplace on claude.com.